`ThrottledRenderer` is the frame rate control example in the Zoom plugin's Linux Video SDK guide. It stores the time of the last rendered frame from `std::chrono::steady_clock`. In `onRawDataFrameReceived`, a frame arriving less than `1000 / target_fps_` milliseconds after that time is skipped; otherwise the timestamp is updated and the frame is rendered. The example target is 30 fps.

```cpp
class ThrottledRenderer : public IZoomVideoSDKRawDataPipeDelegate {
    auto last_frame_ = std::chrono::steady_clock::now();
    const int target_fps_ = 30;
    
    void onRawDataFrameReceived(YUVRawDataI420* data) override {
        auto now = std::chrono::steady_clock::now();
        auto elapsed = std::chrono::duration_cast<std::chrono::milliseconds>(now - last_frame_);
        
        // Throttle to target FPS
        if (elapsed.count() < (1000 / target_fps_)) {
            return;  // Skip frame
        }
        
        last_frame_ = now;
        RenderFrame(data);
    }
};
```